**Validating a version-controlled plugin list for Slack**

A team that keeps its list of plugins for Claude in Slack under version control can't assume that any list it writes will be accepted. The list is sent to a Claude Tag Bundle, which gives Claude tools in attached channels and workspaces, and the beta Claude Tag API (Claude Enterprise organizations only) rejects plugins that fail its conditions for being added. Eligibility of each plugin, the rules for list entries, and the applicable limits all come from the Claude Tag Bundle rules and limits, so check the list against them.